**Fysigo plugin: sign-in and access**

The Fysigo plugin, an 18+ only Claude marketplace plugin for running a Fysigo coaching practice, asks the user to sign in to Fysigo once. Its listing also states the limit on Claude's access: "Claude only sees what you can see in the app." By that account, Claude's view through the plugin is bounded by the signed-in user's own view inside the Fysigo app.